**Where do I manage what we pay for Claude through Google Cloud?**

*I'm new on the team and inherited a project that uses Claude Models on Google Cloud (Anthropic managed). Someone else set it up, and I can't work out where the subscription lives.*

Look in Google Cloud Marketplace, at https://console.cloud.google.com/marketplace. That is where you manage the subscription and billing for Claude Models on Google Cloud (Anthropic managed), the Claude API that Anthropic runs and you reach through a Google Cloud project.

Marketplace is also where a subscription starts. Setup begins with finding the **Claude Models on Google Cloud (Anthropic managed)** listing and clicking **Subscribe**, which requires permission to purchase in Marketplace on the billing account. When you need help with a billing matter, contact Google Cloud Support.